Getting a consistent first pass no matter which reviewer picks up a contract depends on everyone using the same playbook, red-flag list and fallback positions. In Claude Cowork, those standards can be built into a skill and shared with teammates. After a review, a user can ask Claude, "Make what we've done in this task so far into a skill, or edit the /review skill with my feedback." The result is either a skill of their own or a customized version of the Commercial Legal plugin's `/review`.